While gathering sources for a thesis chapter, a graduate student sees Claude in Chrome request access to a website she didn't intend it to visit. Her instinct is to close the browser to make sure nothing happens.

There is a button for this. Claude in Chrome shows a **New permissions required** prompt on websites where it needs approval for every action, and it asks before accessing the page or doing anything there. Choosing "Decline" prevents Claude from taking that action. She can then try a different approach, for instance by pointing Claude to another site for the same material, or skip the task altogether.

The prompt's other two options, "Allow this action" and "Always allow actions on this site," both let Claude proceed. Claude in Chrome is available on paid plans: Pro, Max, Ultra, Team and Enterprise.